# Design note: wrapping the Claude API organization webhook update call

This note covers an internal helper around `POST /v1/organizations/webhooks/{webhook_endpoint_id}`, the Claude API operation that updates a webhook endpoint owned by the organization rather than by one of its workspaces.

**Inputs.** The helper takes the endpoint ID plus any of the five body parameters: `description`, `enabled_events`, `name`, `state` and `url`. Every one of them is optional, and the API changes only the fields that are sent, so the helper must omit the ones the caller did not supply.

**Validation.** These checks mirror the API's limits:

- `webhook_endpoint_id` is a string no longer than 2048 characters.
- `url` is an HTTPS URL with a length of at least 1.
- `state` is either `"disabled"` or `"enabled"`.
- `enabled_events` entries come from seven event types, among them `external_key.failed`, `external_key.recovered` and `external_storage.failed`.

**Naming.** The helper's event argument should be presented as the complete list, because the API replaces the whole set with it. An empty list leaves the set unchanged, so the helper warns a caller who passes one.

**Headers.** `anthropic-beta: webhooks-2026-10-07` is always attached. `anthropic-version` is an optional header.

**Errors.** A `404` can mean that the beta header is missing or that Anthropic has not yet turned organization webhook endpoints on for the organization, which it does one organization at a time. With the header built in, the helper's error message should mention the second possibility.

**Scope.** The feature is in beta and is not available to organizations with HIPAA readiness enabled.